**Q: I added our internal site to `allowedEgressHosts`, and Claude still can't fetch it. I thought that key opens network access. What am I missing?**

Check your corporate firewall. Claude Desktop on third-party (3P) has two network boundaries, and they are independent of each other:

* The **perimeter firewall** belongs to your corporate network and controls what the device can reach.
* The **agent egress allowlist**, set by the `allowedEgressHosts` key, controls what the agent's web-fetch and shell tools can reach.

Listing a host in `allowedEgressHosts` only clears the second boundary. If the perimeter firewall blocks that host, it stays unreachable no matter what the key says, so ask your firewall team whether the device is allowed to reach the site.